**I skimmed the Lorikeet plugin page in the Claude marketplace and only noticed list_guardrails. That's the one guardrail tool, correct?**

It is one of several. The Lorikeet plugin for Claude lists three tools with "guardrail" in the name, along with a tool for message checks:

- `list_guardrails`
- `list_agent_guardrails`
- `get_guardrail`
- `list_message_checks`

Note that `list_guardrails` and `list_agent_guardrails` are separate entries, and that `get_guardrail` is spelled in the singular. In the listing's order, `list_message_checks` sits between `list_guardrails` and `list_agent_guardrails`, and `get_guardrail` follows them. Lorikeet describes itself as a platform of AI agents used by complex and regulated businesses.